Upload time limits in Claude connector file transfers, built on the experimental `io.modelcontextprotocol/files` MCP extension, apply to the storage that receives the user's file. There are three:

- Receiving the file and responding: the longer of 80 seconds, or 30 seconds plus 1 second for each 4 MiB.
- Responding after the last byte: 60 seconds, which also count toward the first limit.
- Pausing while reading: 30 seconds.

Going over any one of them fails the upload.